**Q: What does the Retriever actually do in a multi-search RAG setup?**

It coordinates. In the multi-search retrieval-augmented generation (RAG) pipeline taught in Claude Academy's "Claude with Amazon Bedrock" course, the `Retriever` class sits in front of two search indexes: `VectorIndex`, which does semantic search with embeddings, and `BM25Index`, which does lexical keyword search. For each query, it goes through four steps:

1. It receives the user's question.
2. It forwards that question to both the `VectorIndex` and the `BM25Index`.
3. It collects the results that each one returns.
4. It merges those results with a ranking algorithm.

The ranking algorithm used in the course is Reciprocal Rank Fusion (RRF), which turns the two separate result lists into one ordered list of text chunks.